The Customer.io connector gives Claude both email production and email analysis abilities. On the production side, Claude can draft emails, QA them, and publish them in Customer.io's Design Studio. On the analysis side, it can examine deliveries, opens, clicks, and conversions, and it can diagnose deliverability.